**Q: My `.env` template ships with a blank `ANTHROPIC_API_KEY=` line that gets exported. Harmless for `ant`, since there's no value?**

That blank line does cause trouble. The `ant` CLI for the Claude API treats `ANTHROPIC_API_KEY=""` as a credential: the variable keeps its place in the precedence order, ahead of your `ant auth login` profile, and the request authenticates with an empty key. There is no fallback to the profile.

The variable has to be unset, so remove the line from what you export. For a single command, strip it with `env -u`:

```sh
env -u ANTHROPIC_API_KEY -u ANTHROPIC_AUTH_TOKEN ant models list
```

`ant auth status` reports which credential source won, which lets you check the fix.